A publishing group has two separate Claude Enterprise organizations, one for its magazines and one for its textbook division. A network engineer wants to sync each division's permitted address ranges from an internal inventory, and asks who can give her a credential and whether one will do for both.

The Admin API's IP allowlist endpoints (beta, header `anthropic-beta: admin-ip-allowlist-2026-10-22`) take an Enterprise Admin API key in a Claude Enterprise organization. The primary owner creates that key in claude.ai, inside the organization whose list is to be managed. The key reaches only that organization's list.

She therefore needs two keys, each created by the primary owner in the matching organization. Because her job replaces the lists, each key needs the `write:ip_allowlist` scope, which allows both reading and replacing.